An on-call engineer, Wen, is reviewing a plan to put one database behind every tool server so that users' mid-call answers can be reunited with waiting calls. The service will also run in several regions.

SEP-2322, the Model Context Protocol (MCP) proposal titled Multi Round-Trip Requests and created 2026-02-03, spells out the risks of this design. The shared persistent storage layer becomes a critical dependency and a potential single point of failure, so it must provide high availability, replication and backup mechanisms. It also becomes a bottleneck that limits horizontal scalability. Geographic distribution forces a choice between expensive global replication and sticky routing.

Wen can point the team to the proposal's alternative, in which a server processes each request from that request's own contents. The SEP is a Final, historical record, and the current MCP specification governs implementation.